Each computed figure in a tear sheet, such as a margin, a growth rate or net debt, is saved to disk together with the formula and the component values that produced it. A net debt of 2150, for instance, is stored with its formula and inputs under a four-column header:

```
metric,value,formula,components
net_debt_fy2024,2150,total_debt-cash,"4200-2050"
```

Rows like this go into `/tmp/tear-sheet/calculations.csv`, which Claude writes during the calculation pass of the tear-sheet skill in the S&P Global plugin from Anthropic's anthropics/financial-services repository.